Asking to have "the Detective" take a look is how a user gets a review with a plain verdict from one plugin in the Claude marketplace. The review arrives on request, and it belongs to a plugin built around learning the real sequence of events before action is taken. The plugin is Lex's "What If the Detective Built This," listed on claude.com.